**Q: Our people use Cowork and Claude Code a lot, not only chat. Is there an API that shows those sessions and what was said in them?**

Yes. The Claude Compliance API lists the sessions your users run in Claude apps and agents, including Cowork and Claude Code, and retrieves their transcripts. You need a Compliance Access Key with the relevant scope, and the session endpoints serve Claude Enterprise data only. Local sessions run on users' machines and are captured while users are signed in with their Claude Enterprise account. Remote sessions, such as Cowork sessions started on claude.ai web or mobile, are served by the remote session endpoints.